Dana tests a Windows tutoring app and files two bugs. In one build the tutor's own preview never appears. In another the tutor shows up among the students.

The app uses the Zoom Video SDK for Windows, and the video-sdk/windows skill in the partner-built Zoom plugin for Claude (anthropics/knowledge-work-plugins) lists both symptoms. Not seeing yourself means the app subscribed to the wrong user, so it should use `session->getMyself()` for self video. Seeing yourself in the remote list means the app did not exclude self, so it should check `if (user != myself)` before subscribing. The skill's `onUserJoin` example applies that check, using its own `SubscribeToUser` helper:

```cpp
IZoomVideoSDKUser* myself = sdk->getSessionInfo()->getMyself();

for (int i = 0; i < userList->GetCount(); i++) {
    IZoomVideoSDKUser* user = userList->GetItem(i);
    if (user != myself) {
        SubscribeToUser(user);
    }
}
```

The skill's `onUserVideoStatusChanged` example repeats the same comparison.